An audit that passes `activity_types[]=compliance_api_accessed` to the Activity Feed of the Claude Compliance API misses what an Admin API key did on the Admin API, because that usage is logged under other activity types. To see it, drop the filter and match on the actor. Comparing against the key's `api_key_id` is the wrong test, since the relevant ID carries another prefix. The entries to retain have the key's ID in `actor.admin_api_key_id` and an `actor.type` of `admin_api_key_actor`.